A consultant complains to Ahmed, the firm's Claude Enterprise admin, that he doesn't want to re-explain his clients and preferences in every task once Claude Desktop leaves the firm's cloud provider.

Tasks in Claude Enterprise can use each user's memory after two people act. Ahmed turns on **Memory** and **Chat and Cowork unified** in **Organization settings > Capabilities**, and the consultant then turns memory on for himself. Ahmed should know the side effects first. With **Chat and Cowork unified** on, Claude Desktop also moves each user's local projects to their Claude account, and it can move scheduled tasks in the Claude tab to the cloud, in the background and without asking the user. Tasks don't move if the organization has the HIPAA configuration applied. Turning off **Scheduled tasks** in **Organization settings > Capabilities** before users first sign in keeps tasks on their computers.